A property-management startup runs a Claude agent that handles maintenance tickets. Each request carries tenant photos, fetched supplier pages, a long tool list and the whole conversation so far, and the developer fears that cutting anything will make the answers worse.

Most agent requests to the Claude API carry tokens that never influence the answer, and trimming them rarely costs output quality. Claude Platform has two groups of levers for this.

Input trimming reduces what enters a request: dynamic filtering in the web fetch tool, image resizing, tool search with deferred loading of tool definitions, and programmatic tool calling. Context lifecycle management limits what a long loop carries forward: context editing clears stale tool results, and automatic compaction acts at a threshold.

The photos, pages and tools belong to the first group, and the growing history to the second. Not every lever saved money in Anthropic's measurements, so the developer measures each one.